**Four mistaken beliefs about zero data retention for Claude**

Legacy zero data retention (Legacy ZDR) means that Anthropic does not store customer prompts or responses at rest after the Claude API returns its response, except where needed to comply with law or combat misuse. These assumptions about it are wrong.

**"Once we have Legacy ZDR, the choice of model makes no difference."** It does. Anthropic designates some models as Covered Models, and these require 30-day data retention unless your organization qualifies to use them with zero data retention. Each Covered Model has its own Legacy ZDR rule, so look up the specific model.

**"Buying Claude Enterprise gives us ZDR."** The Claude Enterprise and Claude Teams product interfaces are not ZDR-eligible. Claude Code on Claude Enterprise is the lone exception, through an offering that is distinct from Legacy ZDR. An account must be a qualified Claude Enterprise account to get it, and Anthropic enables it as a separate step.

**"Every customer of Claude in Microsoft Foundry can have Legacy ZDR."** Three conditions apply on Foundry: the customer is eligible, the customer requests it, and Anthropic approves the request.

**"Handling health data requires ZDR on top of HIPAA readiness."** An organization that processes protected health information (PHI) with the Claude API should use HIPAA readiness, and ZDR is not needed in addition. The two work differently. HIPAA readiness does not demand immediate deletion. It applies a wider range of privacy and security safeguards, namely encryption, access controls, and audit logging, which protect PHI throughout its lifecycle.